Sisense MCP, the connector between Claude and Sisense analytics, needs one admin setting before it is used. An administrator must add the following origin to Sisense's CORS allowed origins:

```
https://*.claudemcpcontent.com
```

If the origin is missing from that list, charts and dashboards do not render in the conversation with Claude, and users receive text only.